**Pre-launch checklist: tool approvals for a Managed Agents deployment**

Run through these checks on each agent's `tools` array before a Claude Managed Agents integration goes live. Every item concerns the permission policy, the setting that decides whether a call runs, waits for approval, or is assessed by the server.

- [ ] **The built-in toolset states its policy.** Left unset, `agent_toolset_20260401` uses `always_allow`, and its tools execute automatically. The recommended `auto` appears only if someone typed it.
- [ ] **The team knows what `auto` can do.** The server judges every call by its tool, its input and the session content so far, with three possible results: run, deny, or pause for approval. The client therefore still needs an approval handler.
- [ ] **Tools that should always get a human look are overridden.** This entry keeps `auto` as the baseline, holds `bash` for approval and leaves the web tools off:

```json
{"type": "agent_toolset_20260401",
 "default_config": {"enabled": true, "permission_policy": {"type": "auto"}},
 "configs": [
   {"name": "bash", "permission_policy": {"type": "always_ask"}},
   {"name": "web_fetch", "enabled": false},
   {"name": "web_search", "enabled": false}]}
```

- [ ] **`auto` has not been copied onto MCP toolsets by habit.** An `mcp_toolset`, which exposes a connected MCP server's tools, defaults to `always_ask`. Moving it to `auto` allows calls to a third-party service to go through unreviewed, so do that only when fewer approvals were specifically requested.
- [ ] **Custom tools are accounted for.** They share the `always_allow` default, under which each call reaches your application marked `allow`.